The Claude for Foundation Models package, hosted on GitHub as anthropics/ClaudeForFoundationModels, lets Swift apps use Claude through Apple's Foundation Models framework. Its maintenance status has three parts: it is maintained on a best-effort basis, it is provided as is, and it does not accept external contributions. The package is also in beta, targeting the server-side language model API introduced in the OS 27 betas.